`chronograph-portfolio-company-one-pager` is the report-building component of the Chronograph GP plugin for Claude. It generates one-pagers, investor reports and LP (limited partner) quarterly updates for private equity portfolio companies, delivered as fully styled, self-contained HTML. Data reaches it in one of two ways: fetched live through the Chronograph MCP (Model Context Protocol) connection, or read from an uploaded Excel model.